**I'm automating setup of Claude organization webhooks from a deploy script. Are all the credential types equivalent, or does one avoid permission surprises?**

They differ. An Admin API key is the one that can make every request for managing organization webhook endpoints (a beta feature of the Claude API).

The alternatives are an access token with the `org:admin` scope, or a personal or service account key scoped to the organization. What these can do follows the organization role of the account behind them, so a script that creates endpoints needs an account with the `admin` role.

Workspace scoping adds one trap. If an `org:admin` token is scoped to any workspace except your organization's default workspace, it can make none of the webhook management requests, reads included.